**The Claude Console lists our bucket as Active under Storage destinations, but nothing has arrived in S3. Doesn't Active mean data is flowing?**

No. A customer-owned bucket can show as **Active** in **Storage destinations** before the workspace's change takes effect, so that status doesn't tell you that objects are arriving. An **Active** bucket with no objects is expected during the wait, even when your Enterprise Frontier Safeguards (EFS, in beta) setup succeeded.

Look at the bucket itself instead. Send test requests with no sensitive data and watch for new objects under `slab/` or `safeguards-data/slab/`. If another workspace already writes to that bucket, ask your Anthropic account team for confirmation.